A discovery group leader is drafting next month's schedule and needs realistic hours for trying computational binder design, first on a practice target and then on the team's own.

The Binder Gauntlet guide in Anthropic's `anthropics/life-sciences` repository gives estimates. Tool installation, done once by the compute administrator, takes half a day to a day. A first run on the public sample target takes about an hour of session time on one local GPU, or nearer two on a cluster, where each step waits to schedule. Controls and the held-out check take about one GPU-hour in total, which falls within that session time.

Human review is extra: two to three hours for reading, scoring and hand checks. A serious run on the group's own target takes a working day of session time and a day of review.